Nadia is building an internal form that lets colleagues at a travel company edit the approved network addresses for the Claude API. She wants a clear message for each way a submission can be rejected with HTTP status 400, so she needs the complete set.

The Claude API's beta IP Allowlist reference, covering an organization's list of IP address ranges, defines six such errors:

- `ip_allowlist_cannot_remove_last_range`: the list cannot be empty while enforced.
- `ip_allowlist_duplicate_range`: two elements of `ip_ranges` are the same network.
- `ip_allowlist_range_too_broad`: an added range is broader than the API accepts.
- `ip_allowlist_too_many_changes`: one request adds and removes too many ranges.
- `ip_allowlist_too_many_ranges`: the list would exceed the most ranges it can hold.
- `ip_allowlist_would_lock_out`: the list is enforced and the new list omits the request's own address.

Each has an `error_code` and a `details` object that repeats the same `error_code`, so Nadia can map every code to its own message.